The number 100,000 matters to anyone sending long prompts to Claude Haiku 5.5 through the Claude API: once a prompt goes over that many tokens, it costs more. A conversation whose history keeps growing can cross that line, because earlier turns are part of each new request's input. This threshold belongs to Claude Haiku 5.5 alone. Long-context requests to every other Claude model fall under standard pricing.